Tool descriptions and skills deserve an audit against the current Claude model, just as prompts do. They tend to carry the same stale patterns that a prompt audit finds: over-specific instructions such as "verify twice" added for an older model, and text that no longer fits, such as contradictory rules. Include them when reviewing what was written for a different model.